# Lesson: reading the "Thinking" and "Default effort" values of a Claude model

Two values describe how a Claude model thinks before a developer adjusts anything.

## The thinking value

"Adaptive" means that the model decides how much to think, steered by the effort parameter. Extended thinking is a separate mode found on earlier models, where the developer sets the amount manually through `budget_tokens`. The two terms are not interchangeable.

The words "always on" appear for Claude Fable 5.2, Claude Opus 5.6, Claude Sonnet 5.6 and the legacy Claude Opus 5.5. On Claude Opus 5.5 there is no way to turn adaptive thinking off, and effort is the control for thinking depth. Claude Haiku 5.5 is listed as "Adaptive" with no "always on" qualifier.

## The default effort value

This is the value that the effort parameter takes on the Claude API when none is set. A model with no value here doesn't support the parameter at all.

| Model | Thinking | Default effort | Reliable knowledge cutoff |
| --- | --- | --- | --- |
| Claude Fable 5.2 | Adaptive (always on) | `high` | June 2026 |
| Claude Opus 5.6 | Adaptive (always on) | `medium` | October 2026 |
| Claude Opus 5.5 | Adaptive (always on) | `medium` | June 2026 |
| Claude Sonnet 5.6 | Adaptive (always on) | `medium` | October 2026 |
| Claude Haiku 5.5 | Adaptive | `medium` | June 2026 |

## Exercise

A team switches from Claude Opus 5.5 to Claude Fable 5.2 on the Claude API and has never set effort. What changes in these columns? The default rises from `medium` to `high`, since Claude Fable 5.2 is the only current model that starts there. Thinking stays always on, and the cutoff, the date through which knowledge is most extensive and reliable, stays June 2026.